**Q: Half of Claude's answer streamed in and then the connection died. I kept the text! What request do I send to get the rest? I'm using Python.**

Open a new stream with two user messages: the original question, then the saved text with a request to continue. Below, `client` is `anthropic.Anthropic()`, `question` is what the user asked, and `saved` is the text you kept, with its last word removed:

```python
with client.messages.stream(
    model="claude-opus-5-5",
    max_tokens=1024,
    messages=[
        {"role": "user", "content": question},
        {
            "role": "user",
            "content": f"Your previous response was interrupted and ended with {saved} Continue from where you left off.",
        },
    ],
) as stream:
    rest = ""
    for text in stream.text_stream:
        rest += text
```

`rest` collects the resumed text, which you then join to `saved`. This Messages API pattern works for text only, on Claude 4.6 and later models.